**I teach, and a colleague told me that flashcards made with Quizlet inside Claude can be reused as a class activity at no charge. Did I hear that correctly?**

You did, going by Quizlet's listing in the Claude marketplace. Quizlet is a plugin that generates flashcards inside Claude from a prompt, a file or notes, and its listing addresses teachers directly. It describes two steps in order. First you review the generated flashcards, and then you turn them into an activity. The listing says that the activity is free, that it can be either in-class or at-home, and that making it takes seconds.